A graduate student opens an unfamiliar instrument export with dozens of columns: serial numbers, file names, sample labels, settings, room humidity and raw readings. She wants a quick way to sort each one.

The instrument-data-to-allotrope skill, in the Bio-Research plugin of anthropics/knowledge-work-plugins, has a field classification guide with a decision tree that asks what a field is about and points to an Allotrope Simple Model (ASM) document. Fields about the instrument itself split two ways: hardware specs go to `device-system-document`, and software and files go to `data-system-document`. Sample ID, name, type and batch go to `sample-document`. Configurable parameters go to `device-control-aggregate-document`. Environmental conditions such as temperature and humidity go to `device-control-document`. Raw instrument output, a direct reading, goes to `measurement-document`. Further branches handle computed values, timing and the operator.